**Quick check on HIPAA status: async tools in Claude Managed Agents, eligible or not?**

Not eligible. Async tools, a beta feature that lets an agent go on working and replying while its tool calls run, have a HIPAA status of "Not eligible." The restriction isn't special to this feature. It applies to all Managed Agents sub-features, so no other part of Claude Managed Agents gives you an eligible route.

Be careful not to borrow the exception from the zero data retention (ZDR) terms. Async tools aren't eligible for ZDR except for self-hosted Managed Agents under Legacy ZDR, but that carve-out is stated for ZDR. The HIPAA status is given with no such exception.